Fast mode is Claude's premium-priced speed option, producing up to 2.5x higher output tokens per second.

| Model | Input per million tokens | Output per million tokens |
| --- | --- | --- |
| Claude Fable 5.2, Claude Mythos 5.2 | $16 | $80 |
| Claude Opus 5.6, Claude Opus 5.5 | $8 | $40 |
| Claude Opus 5 (research preview) | $10 | $50 |

Prompt length doesn't change these rates. They hold across the full context window, including requests with more than 200k input tokens.